When a subpoena has been served and no legal hold is in place, the triage memo in Anthropic's claude-for-legal litigation-legal plugin directs the user to run `/legal-hold [slug] --issue` with the subpoena's scope, where `[slug]` is the subpoena's short identifier. Five further checkboxes follow: engaging outside counsel, scheduling a meet-and-confer, logging a matter (usually yes unless it is the smallest kind of third-party documents subpoena), analyzing insurance or cost-shifting when burden is large, and escalating internally. Together they form the subpoena-triage skill's immediate-actions checklist.